**Q: New tenant admin here. What are the steps to add an email domain in Claude for Government, and does the order matter?**

Order matters. Verify the domain of your own email address first, or you can lose access. If your agency doesn't own that domain, contact your Anthropic representative before verifying any domain at all.

Domains that Anthropic registered for you during onboarding are verified already. To add another on the Identity and access page:

1. Type the domain into the **Claim a domain** field and click **Claim**.
2. Publish the DNS TXT record you are shown on that domain.
3. When the record is live, click **Verify now**, and the domain becomes active.